The clinical-trial-protocol skill in Anthropic's `anthropics/life-sciences` repository describes how data queries and the study database are handled. The system generates automated queries for missing or inconsistent data, and monitors raise manual queries during visits. The site either corrects the data or gives an explanation, after which a monitor or data manager reviews and closes the query. User acceptance testing of the database precedes go-live. Database lock for analysis comes after all queries are resolved and monitoring is complete.